Copies of API requests and responses may be kept by any data-retaining workspace once an organization on Claude Models on Google Cloud (Anthropic managed) gains access to the beta Enterprise Frontier Safeguards. They may sit in your bucket or in storage Anthropic manages, and they survive later reconfiguration of the workspace or organization. Two paths let your team read one: Anthropic flags the copy for your review, or you have connected **Safety Case and Transcript storage**.